Two teams at an airline-loyalty chatbot project are passing a ticket back and forth. The group that looks after encryption keys says storage is at fault, the storage group blames the key, and meanwhile a flagged conversation still won't load.

The error they received doesn't settle the argument. With a 400 on a Safety Cases API message read (a request to read a flagged message on Claude Platform), the value `customer_storage_refusal_unattributed` in `error.details.error_code` means that either the customer-managed key or the bucket refused the read. Anthropic can't tell which one, so both teams have something to check. This differs from `cmek_key_disabled`, which points to the key, and `storage_bucket_unreadable`, which points to the bucket. Once they fix the cause, they try the read again and contact their Anthropic account team if the error continues.